# What-if analysis: a `runc` RuntimeClass without `scheduling` in self-hosted Claude Managed Agents

Suppose an operator trims the Kubernetes RuntimeClass for `runc`, the standard container runtime, down to its name and handler. The sandbox nodes are prepared correctly: each carries the label `cma.anthropic.com/sandbox-node=true` and the taint `cma.anthropic.com/sandbox-node=true:NoSchedule`.

**What still holds.** The taint continues to keep other pods off the sandbox nodes, which must run sandboxes and nothing else.

**What is lost.** A RuntimeClass chooses the nodes for sandbox pods as well as their runtime. Once `scheduling` is gone, sandboxes can run beside your other workloads. Under `runc`, agents' commands share the node's kernel, so a kernel flaw can give an agent control of the node and of every pod there.

**What the class must contain.** The block has a node selector that matches the label and a single toleration that matches the taint:

```yaml
scheduling:
  nodeSelector:
    cma.anthropic.com/sandbox-node: "true"
  tolerations:
    - key: cma.anthropic.com/sandbox-node
      operator: Equal
      value: "true"
      effect: NoSchedule
```

**How to see where sandboxes landed.** Sandbox pods live in the `cma` namespace and carry the label `anthropic.com/role=sandbox`. With a session running, this command prints the name, runtime class and node of each one:

```bash
kubectl -n cma get pods -l anthropic.com/role=sandbox \
  -o custom-columns=NAME:.metadata.name,RUNTIME:.spec.runtimeClassName,NODE:.spec.nodeName
```

A correct setup shows one of the reserved sandbox nodes in the `NODE` column.